**Once I hook Wispr Flow up to Claude, does Claude go through my account on its own, or only when I ask for something?**

Only when you ask, according to the Wispr Flow listing in the Claude marketplace. The listing says that everything stays tied to your account and is "accessed only when you ask." After the connection is made, you phrase a request in natural language, and Claude queries your Wispr Flow account to bring up the relevant meeting, transcript or note. That statement about access comes from the listing's own description of how the integration works.